**What comes back after requesting a user profile action link**

After a caller asks the Claude API for a link that sends a user profile's end customer to the Verification Portal, the result is a URL meant to be passed along to whoever performs the requested action. Create Action URL, the endpoint in the beta user profiles API that handles this request, delivers the URL in an object of type `BetaUserProfileActionURL`.